A Messages API request on Claude Platform is routed through the workspace that its credential acts on. This matters for platforms that offer Enterprise Frontier Safeguards (EFS) to customers: when the credential acts on the wrong workspace, the request can still succeed, but without EFS. A successful response from the Messages API is therefore no confirmation that EFS applied, and the workspace needs to be chosen according to the kind of credential in use.